A user who has worked through the Console quickstart for Claude Managed Agents will recognize the order used by the product's onboarding flow. The user first explains the job in full. An agent config is then drafted from that explanation, the sandbox is defined in an environment config, and a session, meaning a run of the agent, comes last. Both paths share this four-step arc, summarized as describe -> agent -> environment -> session.